The `ant` CLI lets developers version Claude API resources in YAML files. It is a command-line client for the Claude API, and Anthropic launched it on April 8, 2026. YAML versioning was one of three capabilities named at launch. The other two were faster interaction with the Claude API and native integration with Claude Code.